Restricting a list of Enterprise Frontier Safeguards (EFS) buckets to particular customers looks different in each Claude SDK, although all of them set the Admin API's `user_profile_ids[]` filter on External Storage (the API's term for registered buckets). Java calls `.addUserProfileId()` and Rust calls `.user_profile_ids()`. Go and PHP capitalize the "ID", as `UserProfileIDs` and `userProfileIDs` respectively, while C# writes `UserProfileIds`. On the command line, the CLI flag is `--user-profile-id`. Python, TypeScript and Ruby keep the snake-case `user_profile_ids`.